A backend developer opens Claude Code in `services/billing`, a subfolder of his company's repository, and trusts just that folder. Claude now asks permission whenever it wants to see which files changed or read the commit history.

Claude Code 2.1.349 (December 16, 2026) changed Claude's `git status`, `git diff` and `git log` to ask first where you trust only a folder inside the repository. Auto mode is the exception and doesn't ask in this way.

To stop the prompts, he trusts the repository's top folder rather than only `services/billing`. A friend who keeps her dotfiles in Git has a special case, because her repository's top folder is her home. She uses `--add-dir ~` instead:

```bash
claude --add-dir ~
```